# Before and after: five behaviors of Claude Code

The table compares what Claude Code did earlier with what it did once each listed version shipped.

| Area | Earlier | After the change | Version |
|---|---|---|---|
| Permission mode name | "default" | "Manual" | 2.1.200 |
| Stacked slash skills | Only the first loaded | All leading skills load, up to 5 | 2.1.199 |
| `/code-review` cleanup finders | Five | One | 2.1.196 |
| Background shells on Windows when the session's process stops | Killed | Handed off | 2.1.196 |
| Decorative glyphs in screen-reader output | Not hidden | Hidden | 2.1.200 |

The rename to "Manual" covered the CLI, `--help`, VS Code and JetBrains. Both `--permission-mode manual` and `"defaultMode": "manual"` are accepted, and `default` remains valid next to them.

A stacked invocation is a line that opens with several skills, such as `/skill-a /skill-b do XYZ`.

For the `/code-review` workflow, the changelog puts the saving from the merged finders at roughly 25% of token usage.

The Windows row belongs to a wider reliability change for background sessions. Long-running commands and workflows began to survive a stop, restart or update of the session's process. Workers killed by a daemon restart are resumed automatically, from where they left off, the next time the agents view opens.

Screen-reader output changed in two further ways in 2.1.200. Transcript symbols are read as short labels, and nested tables are read as `Header: value.` lines.